# Where Claude Office add-in data lives: Windows and macOS compared

The Claude Office add-in keeps its data in browser storage on the user's own machine. According to the export-data guide in the claude-for-msft-365-install plugin, these folders are plain and readable without running anything, which makes them a good thing to show an admin who is skeptical. The export scripts, `export-addin-data.sh` and `export-addin-data.ps1`, print the same paths in their `--help` and `Get-Help` output.

| | Windows | macOS |
|---|---|---|
| Storage is separated by | Signed-in Office account | Office app, in a per-app sandbox container with its own history |
| Origin folders are named with | The origin itself | A salted hash |
| How to identify an origin | Read the folder name | Read the plaintext `origin` file in the subfolder |

An origin is the `scheme://host:port` from which the add-in page loads.

**Windows.** Paste this into File Explorer:

```
%LOCALAPPDATA%\Microsoft\Office\16.0\Wef\webview2
```

From there, open `<account>\2\[n]\EBWebView\Default\IndexedDB\`. A typical folder name is `https_pivot.claude.ai_0.indexeddb.leveldb`. The `<account>` folder is a GUID: a personal Microsoft account ends in `_LiveId`, while a work or school account ends in `_ADAL`.

**macOS.** Excel's data is under:

```
~/Library/Containers/com.microsoft.Excel/Data/Library/WebKit/WebsiteData/Default
```

Each subfolder is a single origin. Inside it, the chat history folder is `IndexedDB/<uppercase SHA-256 of "claude-chat-history">`, and the hash can be confirmed with:

```bash
printf 'claude-chat-history' | shasum -a 256
```